**A Participant's Path Through Section 5 of a Skill-Drafted Protocol**

The Clinical Protocol Foundation subskill (`references/02-protocol-foundation.md`) is Step 2 of the clinical-trial-protocol skill in Anthropic's anthropics/healthcare repository. It has Claude write Section 5, Study Population, a critical section of roughly 200 lines. Its five subsections can be read as stages a participant passes through.

**Stage 1: Identification (5.5, Strategies for Recruitment and Retention, 30 lines).** The protocol explains where participants come from, such as clinic populations, registries, advertisements and referrals. Recruitment materials are subject to approval by the institutional review board (IRB). The target enrollment rate and the length of the enrollment period are set here.

**Stage 2: Eligibility (5.1, Inclusion Criteria, 100 lines; 5.2, Exclusion Criteria, 60 lines).** The candidate is measured against both lists.

**Stage 3: Screen failure, for some (5.4, Screen Failures, 20 lines).** Anyone who consents but does not meet eligibility is a screen failure. The reason is documented, and the failure is reported to the IRB and in study records. Whether that person may be re-screened, and in which circumstances, is something the protocol must specify.

**Stage 4: Before the first dose.** Under 5.1, women of childbearing potential (WOCBP) need a negative pregnancy test, specified as serum or urine, within a stated number of hours before first dosing.

**Stage 5: On study (5.3, Lifestyle Considerations, 20 lines).** Any dietary or activity restrictions apply, and contraception follows the inclusion criteria. One of those criteria defines WOCBP and names acceptable effective methods. A separate one requires males with a WOCBP partner to use effective contraception for a specified duration. The retention strategies in 5.5 include regular communication, flexible scheduling, minimizing burden and reimbursing time and travel.

**Stage 6: Afterward.** The WOCBP contraception requirement continues for a number of months after the study, as set by the protocol.